**Q: So I just swap the type string from `computer_20251124` to the new one and keep everything else in the tool definition, right?**

No, the swap involves more than the string. On models that reject `computer_20251124` with a 400, such as Claude Opus 5.6 and Claude Sonnet 5.6, the whole replacement definition is this:

```json
{"type": "computer_toolset_20260801"}
```

Drop the `name` field and the display size from the definition, and stop sending a beta header for it, because `computer_toolset_20260801` takes none of the three. The code that runs tool calls changes too: update your agent loop so it handles member tool calls from the toolset. The same migration applies to Claude Opus 5.5 on the Claude API, and to Claude Fable 5.2 and Claude Mythos 5.2 outside Amazon Bedrock.